Claude Code plugins package customizations so that others can install them, and Anthropic's list of common use cases includes these three:

- Sharing workflows: developers can pass along debugging setups, deployment pipelines, or testing harnesses.
- Connecting tools: teams that link internal tools and data sources through MCP (Model Context Protocol) servers can speed up the process using plugins with the same security and configuration protocols.
- Bundling customizations: framework authors or technical leads can package multiple customizations that work together for specific use cases.